**`resolved_by`, `resolved_at`, `actor` and `spend_summary` on an approved request**

These four fields appear on a spend limit increase request returned by the approve endpoint of the Claude Enterprise Admin API, which is in public beta for Enterprise organizations with usage credits enabled. In Anthropic's example response, three of them look like this:

```json
"resolved_at": "2026-05-11T10:05:02Z",
"resolved_by": {
  "type": "scoped_api_key_actor",
  "scoped_api_key_id": "apikey_01ZyXwVuTsRqPoNmLkJiHg"
},
"spend_summary": null
```

`resolved_at` carries a timestamp, `resolved_by` identifies an API key, and `spend_summary` is null. The fourth field, `actor`, is the member who made the request, given as a `user_actor` with `user_id`, `name` and `email_address`.